The written-consent skill of Anthropic's corporate-legal plugin (anthropics/claude-for-legal) is designed for day-to-day board consents that have a direct precedent in the user's consents repository or seed documents. Its scope warning calls routine actions the right use case and gives four examples: officer appointments, equity grants, annual authorizations and standard contract approvals. For these, the skill finds a prior consent that matches closely, adapts it to the current action and produces a clean draft.